Irrigation, livestock, machinery, harvest records: a farm management agent has 85 actions in all. On Claude Opus 5.5 the developer picked 20 to have their inputs held to a schema and wrote validators by hand for the other 65.

The feature in question is strict tool use, switched on per tool with `strict: true`. Claude 5.5 and earlier models allow 20 strict tools per request. Claude Opus 5.6 allows 256, so the count of 85 is no longer an obstacle. The limits on optional and union-type parameters don't apply on Claude Opus 5.6 either.

The other JSON Schema limitations still hold, so `strict: true` belongs only on custom tools whose `input_schema` fits them. For example, every object must set `additionalProperties: false`. The agent should also handle the `schema_enforcement_failed` stop reason, which marks a rare response that didn't match the schema.